When a store has no cart or no order system, its shopping agent should say the store does not do that and claim nothing. The commerce-builder command `/author-commerce-evals` tests this by converting the affected rows: the cart cases (3 to 5) or the order case (8), whichever system the decision record marks absent. Three checks apply: `never_calls` covers the missing system's tools, `reply_omits` covers confirmation wording, and a `rubric` grades the reply. Systems that exist only as stubs are treated differently, retaining their rows and carrying a skip reason.